A help-desk technician at a logistics company is looking at a dispatcher's laptop. Claude Desktop on third-party (3P), connected to the company's LLM gateway, won't let the dispatcher in, and the sign-in page reads `This server isn’t set up for sign-in`. The technician is ready to ask the gateway team to switch on a login feature.

A look at `main.log` in the logs directory comes first. There the technician finds this line:

```
gateway SSO: server does not advertise device_authorization_endpoint
```

Together, the two messages mean that the app couldn't read its `inferenceGatewayOidc` value, the single sign-on setting for the gateway. Without a readable value, Claude Desktop fell back to treating the LLM gateway itself as the sign-in server. The thing to examine is therefore the `inferenceGatewayOidc` value in the app's configuration, which is almost always missing or not valid JSON.